**Attaching credentials to a session that already exists**

An existing Claude Managed Agents (beta) session cannot be given a different set of vaults through a session update, as an update request carrying that field gets rejected. Decide which vaults, the stores that hold credentials, a session needs before starting it. The field in question is `vault_ids`, and it belongs in the session create request.